To get suggested improvements that reflect a whole system's design, a developer can give the model the full codebase at once: source files, tests and documentation together. According to Anthropic's August 12, 2025 announcement, the model can then grasp project architecture and spot cross-file dependencies. Anthropic called this use case large-scale code analysis and tied it to the 1 million token context window of Claude Sonnet 4.